**Q: I've shipped plenty of SDK integrations, but not with Zoom. Any rules of thumb for choosing the values I pass as `trackingId` in the Meeting SDK Web?**

Three best practices are given in the Meeting SDK Web reference of the partner-built Zoom plugin, found in Anthropic's knowledge-work-plugins GitHub repository. First, use consistent IDs across sessions; the purpose of a tracking ID is to identify a user across sessions, so the same user should get the same value on each join. Second, don't include sensitive data in tracking IDs. These values appear in meeting participant reports, dashboard analytics and webhook payloads. Third, document your tracking ID schema, meaning the format your IDs follow.